Judging whether an output is complete was the skill that 95 surveyed Claude Academy participants felt least sure of, with a mean self-rating of 3.5 out of 5. They scored themselves 3.7 on judging whether work is correct and 3.9, the top result, on knowing when verification is needed. The means describe this opted-in sample only. They appeared in the survey module results of the September 2026 Anthropic Education Report "How people check Claude's work".